**One question typed, many requests sent**

The administrator of a research team's Anthropic API key sees more traffic than expected. A colleague insists that she ran a single comparison question in a Python notebook. Both accounts can be true if she used LlamaIndex's `SubQuestionQueryEngine`, which splits a question that spans several documents into sub-questions and answers them individually.

The Claude Cookbook notebook "SubQuestionQueryEngine" (March 1, 2024), configured with `Anthropic(model="claude-opus-5-5")`, logged a separate request to the Claude Messages API for each sub-question's answer. A single `aquery` call therefore meant several API calls. To watch them, the colleague can copy the notebook's logging setup:

```python
import logging
import sys

logger = logging.getLogger()
logger.setLevel(logging.INFO)
logger.handlers = []
handler = logging.StreamHandler(sys.stdout)
handler.setLevel(logging.INFO)
logger.addHandler(handler)
```

Each call then showed up in the notebook's output as:

```
HTTP Request: POST https://api.anthropic.com/v1/messages "HTTP/1.1 200 OK"
```